**One Drive file per Claude chat, or can I add more?**

You can add more. Claude's Google Drive connector lets you put multiple files into a single chat, which gives Claude fuller context for your question. To add a file, click the plus sign in the chat, select "Add from Google Drive," and then search your recently accessed documents or paste a document's URL. The condition is size: the documents must fit within the conversation's context window, which is the amount of content that Claude can work with in that conversation.